**A TypeScript MCP server that compiles but ignores 2026-07-28 clients**

If a TypeScript Model Context Protocol (MCP) server builds cleanly and works with 2025-era clients yet does not serve clients on the 2026-07-28 revision, check how it was started. Serving both eras is what `serveStdio` provides when given a factory function such as `buildServer`, which returns a new `McpServer`. The startup line that restricts a server to the 2025 era, while remaining valid code, is the hand-wired form:

```typescript
server.connect(new StdioServerTransport())
```